An event planner opens Monday.com every morning to run her jobs. She has no dedicated system for clients and deals, and she doubts she would remember to check a new spreadsheet.

The crm-autopilot skill in Anthropic's Small Business plugin has Claude build a lightweight CRM, a simple record of contacts, deals and activity, for owners without one. Among Google Sheets or Excel, Notion and Monday.com, the skill rates Monday.com the strongest, provided the owner already uses it. Board items act as records, per-column updates work, and both reading and writing are supported. The contact timeline already holds emails, calls, meetings and notes. For an owner who is in Monday.com daily, the skill says maintaining their boards beats building a sheet they will forget to open.